**The `SessionEnd` time budget in Claude Code**

`SessionEnd` hooks in Claude Code share a budget of 1.5 seconds, whatever their type. The budget covers them together and isn't granted to each hook separately. If your settings give a hook a longer `timeout`, a per-hook field measured in seconds, Claude Code raises the budget to match that value. The increase stops at 60 seconds.